**I'm on a Claude subscription. A coworker says I have to set ENABLE_PROMPT_CACHING_1H to get the one-hour cache in Claude Code. True?**

Not while you are within your plan's included usage. In that case Claude Code requests the 1-hour prompt cache TTL (time to live) automatically on the main conversation, with no variable needed.

The variable matters for subscription users who are drawing on usage credits, the additional usage purchased beyond rate limits. If that describes you, set `ENABLE_PROMPT_CACHING_1H=1` to keep the 1-hour TTL. Weigh the cost before you do, because 1-hour cache writes are billed at a higher rate. The default TTL, when the 1-hour one isn't requested, is 5 minutes.